**Our PHP dashboard shows just a handful of our Anthropic org's members even though we have many more. I'm calling `->getItems()` on the list result. What am I missing?**

`->getItems()` gives you a single page. In the PHP SDK, the Claude Platform Admin API (organization management) lists members like this:

```php
$client->beta->organization->users->list(limit: 10)
```

The result offers two ways to read it. `->getItems()` returns the members on that one page. `->pagingEachItem()` auto-pages, requesting further pages so that you see every member:

```php
$client->beta->organization->users->list(limit: 10)->pagingEachItem()
```

Switch the dashboard to `->pagingEachItem()`. That method requires version 0.55.0 or later of the PHP SDK, so upgrade first if your installed version is older.